"It's not really close," said Riley Brown of how Claude compared with the other AI models his company had used, calling it consistently the best of them. Brown is a co-founder of Vibecode, which evaluated other leading models and made Claude the default in its app. His view, quoted in Anthropic's case study, is that building apps directly on a phone wouldn't be possible for people without Claude.